Suppose an analytics service at `https://analytics.example.com/mcp` authenticates callers with an API key passed in an HTTP header. To have MCP (Model Context Protocol) clients send that header, its publisher describes the header in the `server.json` file submitted to the MCP Registry, currently in preview. The header is named `X-API-Key` and flagged as both required and secret:

```json
{"type": "streamable-http", "url": "https://analytics.example.com/mcp", "headers": [{"name": "X-API-Key", "description": "API key for authentication", "isRequired": true, "isSecret": true}]}
```

This whole object is one entry of the `remotes` array, and the part that carries the header instruction is its `headers` property.